**Sessions killed while a company gateway holds the line open**

At Aisha's company, API traffic passes through a gateway configured with `ANTHROPIC_BASE_URL`. The gateway sometimes holds a response open with keep-alive pings. Her TypeScript Agent SDK host ends any session that produces no text for a while, so it terminates sessions that are still alive.

Claude Code gives the host a better signal. Its stream watchdog, which aborts requests whose body stops streaming after the headers, waits out such a response. Meanwhile, a host that sets the `includePartialMessages` option keeps receiving `ping` stream events. Aisha should treat those frames as proof of liveness and reset her own timer on them, instead of timing the session out on silence.

The Claude Code version matters. Before v2.1.257, these frames stopped 5 minutes after the last real stream event, so on older versions they could end while the gateway still held the response open.